Every morning a support lead, Amara, copies the product FAQ, a database schema and notes from an internal API into a chat window so that the assistant has background for its answers. Her team's developer can replace that routine with resources in the Model Context Protocol (MCP). Resources are passive, read-only data sources that an MCP server exposes, giving structured access to information from files, APIs, databases or any other source an AI needs for context.

The AI application retrieves each resource with a `resources/read` request and supplies the content to the model as context. Amara's need is background information and not an action, so resources fit better than MCP tools, which are functions the model calls to do things like write to a database or modify files.